**Splitting usage by codebase on one collector**

Priya runs the platform team at a logistics company. Forty engineers send Claude Code telemetry to a single shared collector, and she wants to know how much usage belongs to the billing service and how much to the mobile app. Until now she has guessed from who works on what.

Claude Code's OpenTelemetry export can label the data itself. On Claude Code v2.1.269 or later, one environment variable, which is off by default, tags both metrics and events with the identity of the session's repository:

```bash
export CLAUDE_CODE_ENABLE_TELEMETRY=1
export OTEL_METRICS_INCLUDE_REPOSITORY=true
```

The labels arrive as attributes whose keys begin with `vcs.`, such as `vcs.repository.name`, so Priya can group usage per repository. They flow only to the exporters she configures. Anthropic's telemetry excludes every `vcs.*` key.